Delivery Hero built an autonomous agent as its bet on Claude. According to the description of the Code with Claude London session "Building AI-native at enterprise scale: monday.com, Doctolib and Delivery Hero," the agent was by then merging more than 100 pull requests (PRs) a day. A pull request is a proposed code change, and merging it brings that change into the codebase. The description gives the figure as "100+ PRs a day."